**Our agent runs in a Claude Managed Agents cloud sandbox and calls the Claude API with a partner organization's key. No errors so far, so are we fine?**

Don't count on it if the sandbox has `limited` network access. As announced on December 15, 2026, the Claude API started rejecting more calls from cloud sandboxes with that setting. Calls that use another organization's API key or token were a named example, and they weren't necessarily the only kind.

The errors reached sandboxes in stages, so a call that still succeeds may come from a sandbox that the change hasn't reached. Review the Claude API calls that your `limited` sandboxes make, and plan to move the affected ones.